The MCP connector, in beta on Claude Platform, works only with Model Context Protocol (MCP) servers that are publicly exposed through HTTP. Two transports are accepted: Streamable HTTP and SSE. A local STDIO server cannot be connected directly, so a Messages API request using the connector has to point to a server with a public HTTP endpoint.